**`count_response` from a compaction-aware token count (Python)**

`count_response`, the object returned by `client.beta.messages.count_tokens` in the example below, exposes two numbers for a conversation using threshold compaction (Claude API, beta). `input_tokens` is the current count, and `context_management.original_input_tokens` is the original count. Besides `model` and `messages`, the call takes the `compact-2026-01-12` beta and the `compact_20260112` edit. It applies existing `compaction` blocks and starts no new compaction.

```python
count_response = client.beta.messages.count_tokens(
    betas=["compact-2026-01-12"],
    model="claude-opus-5-6",
    messages=messages,
    context_management={"edits": [{"type": "compact_20260112"}]},
)
current = count_response.input_tokens
original = count_response.context_management.original_input_tokens
```